**How much past thinking stays in a conversation**

When a conversation on the Claude API continues over several turns, a developer may want to know whether thinking from previous responses remains in context. That question can only be answered once the model is known. Switching to another Claude model is a reason to check again, since the model determines which earlier thinking blocks are kept.